**`last_assistant_message` in a Claude Code Stop hook**

`last_assistant_message` is the field of a Claude Code Stop hook's stdin JSON that holds the final assistant message when Claude finishes a turn. The capture hook used to test self-hosted environments (public beta on Team and Enterprise plans) appends this value to a file named for the session:

```text
$E2E_REPLY_DIR/<session_id>.txt
```

A test driver on the same host as the runner can then read Claude's reply from that file, with no call to the Anthropic API.